**The session event stream for following runs**

The session's event stream is the recommended way to follow a workflow run (one execution of an agent-written program) in Claude Managed Agents (beta). Polling is the alternative to avoid: every request that retrieves or lists the session, its threads or their events counts toward the read limit for Managed Agents endpoints. That limit is one the organization already has, and not something specific to the run.